**Q: If a stored file has expired and I still include its ID in a Claude request, the call just goes ahead without the file, doesn't it?**

No. A Messages API request that references an expired Claude Files API file fails.

Expiry applies only to files uploaded with `expires_in_seconds`, a lifetime counted from the upload that can't be changed later. In the Anthropic Python SDK (0.124.0 or later), the object returned by `client.files.upload` carries `expires_at`, which tells you when the file expires, or is `None` when it has no expiry. If your application saves a `file_id` for reuse, pick an expiry long enough to cover every message that will reference it.